**Q: My iOS app reaches Claude through our own backend relay. I'm about to turn on fallback models. Does the relay need any change?**

It has to forward the `anthropic-beta` header, because fallbacks need it. This applies to the beta Swift package `ClaudeForFoundationModels` when you combine the `fallbacks:` parameter of `ClaudeLanguageModel`, which names models on which the API retries a declined request, with `.proxied` authentication. In that mode the relay at `baseURL` adds the credential server-side and the app ships no key:

```swift
ClaudeLanguageModel(
  name: .sonnet5,
  auth: .proxied(headers: ["X-App-Token": "..."]),
  baseURL: URL(string: "https://api.yourapp.com/claude")!
)
```

Check that your relay passes `anthropic-beta` along before you add fallbacks.